An IT buyer at a chain of clinics, Marcus, is about to license scheduling software that bills every year and renews by itself. He asks in-house counsel whether an ordinary supplier review is the right fit for that sort of deal.

Counsel uses the `/commercial-legal:review` skill from Anthropic's Commercial Counsel plugin, whose routing table has a row for this case. Titles containing Subscription, SaaS, Cloud Services, Order Form with auto-renewal, or Software License with recurring fees are sent to the saas-msa-review skill. The table marks saas-msa-review as an overlay on vendor-agreement-review, which means it is layered on the general vendor review. Two of the entries carry conditions: an order form matches this row when it has auto-renewal, and a software license matches when its fees recur. Marcus's license, with its yearly billing, qualifies.